**Worked example: an NDA redline before and after GC AI**

Anthropic's case study on GC AI, a Claude-powered platform for in-house legal teams, includes an account of redlining (marking up) an NDA. The quote is attributed to Cecilia Ziniti, GC AI's Co-founder and CEO, and describes a legal team supporting a global sales organization that closes deals across dozens of countries.

*Before.* A single NDA redline cycle could take half a day between research, markup, and internal review.

*After.* Attorneys run contracts through GC AI with their playbook loaded and receive a first-pass redline with cited reasoning in minutes. The account ends: "We've been able to absorb a 30% increase in deal volume without adding costs to the legal team."

*What the platform contributes.* Contract review is one of the common in-house tasks for which GC AI has governed workflows, alongside regulatory research and internal legal guidance. GC AI can embed a department's approved positions, risk tolerance, preferred language, and internal guidance into those workflows, which keeps results consistent across reviewing, drafting, and research.

*What the model contributes.* Contract analysis and clause interpretation were the areas in which GC AI's evaluations showed the strongest differences among models. Ziniti said that Claude, for which she gave no version, was more consistent at spotting nuanced obligations or deviations from standard terms and at clearly explaining the reasoning.

*How far the example reaches.* The half-day, minutes, and 30% figures describe one legal team. The broader time figure comes from a structured survey of more than 100 active GC AI customers, in which in-house teams reported saving 14 hours per week on average.